**`type` or `rendererType`?**

Someone reading Zoom Probe SDK docs and examples may find the renderer option called `type` in one place and `rendererType` in another. The Zoom plugin, a partner-built Claude plugin in the anthropics/knowledge-work-plugins repository that helps plan, build and debug Zoom integrations, treats this inconsistency as a compatibility risk. Its reference "Probe SDK Versioning and Compatibility" gives the risk the label "renderer option naming drift".